Catering inquiries for a food truck arrive as loose paragraphs, and the owner's nephew wants the shortest Ruby script that turns one into fixed fields.

Two statements in the Claude Ruby SDK cover the request. The first creates a client with `Anthropic::Client.new`. The second calls `client.messages.create` with four arguments: `model`, `max_tokens`, `messages` and `output_config`. The last one turns on structured outputs, the feature that makes Claude's reply follow a JSON schema, and it holds the schema as a plain hash.

```ruby
client = Anthropic::Client.new

response = client.messages.create(
  model: Anthropic::Model::CLAUDE_OPUS_5_6,
  max_tokens: 1024,
  messages: [{ role: "user", content: "Extract the booking: tacos for Lena's retirement party." }],
  output_config: {
    format: {
      type: "json_schema",
      schema: {
        type: "object",
        properties: { host: { type: "string" }, occasion: { type: "string" } },
        required: ["host", "occasion"],
        additionalProperties: false
      }
    }
  }
)
```

The constant selects Claude Opus 5.6, which supports structured outputs. Keep `additionalProperties: false` on every object.